A purchasing agent leaves supplier workbooks open all week so they are handy. Lately Excel runs out of memory while she uses Claude on a large price list.

Workbooks opened in the same Excel instance share one process, and every Claude for M365 pane sends its commands there. When CPU or memory runs short, waits grow and Excel can stall or crash. Three actions apply to her situation:

- Close the files she is not working in.
- For large files such as the price list, work in one file at a time.
- If Excel runs out of memory with several workbooks open, open Excel in a new instance.